A network engineer at a logistics firm added the company's proxy address and certificate bundle to the organization's central Claude Code configuration. On Monday morning launches, those values seem to be ignored at first.

This is intended behavior of server-managed settings, the Teams and Enterprise feature that delivers configuration from Anthropic's servers. When Claude Code starts from its cached copy, it withholds proxy and TLS variables in the cached `env` block until the server confirms the payload for that session. The category includes `HTTPS_PROXY`, `NODE_EXTRA_CA_CERTS`, and the mTLS client certificate variables `CLAUDE_CODE_CLIENT_CERT` and `CLAUDE_CODE_CLIENT_KEY`.

The aim is to keep a cached proxy or certificate authority from redirecting or intercepting the settings fetch itself. The values stay withheld until a fetch succeeds. Endpoint-managed settings, deployed through MDM or `managed-settings.json`, are unaffected by this withholding.